**Memo to a new teammate: where our Claude refusal retry can run**

You asked which models and platforms we can use with the technique of retrying a refused request on another model. In that technique, our code sees `stop_reason: "refusal"` on a Claude response and sends the same request to the next model in a list.

Twelve models are supported. Six come from the Claude Fable and Claude Mythos families:

- Fable: `claude-fable-5-2`, `claude-fable-5-1`, `claude-fable-5`
- Mythos: `claude-mythos-5-2`, `claude-mythos-5-1`, `claude-mythos-5`

The other six are Claude Opus, Claude Sonnet and Claude Haiku models:

- Opus: `claude-opus-5-6`, `claude-opus-5-5`, `claude-opus-5`
- Sonnet: `claude-sonnet-5-6`, `claude-sonnet-5-5`
- Haiku: `claude-haiku-5-5`

Pay attention to the last entry. Claude Haiku 5.5 comes without server-side fallback, so for any service of ours built on it, a refused request reaches another model only if we detect the refusal and resend the request ourselves.

On platforms, seven are listed, and the status is stable on all seven:

1. Claude API
2. Amazon Bedrock
3. Amazon Bedrock (bedrock-runtime)
4. Claude Platform on AWS
5. Claude Models on Google Cloud (Anthropic managed)
6. Claude Models on Google Cloud (Google managed)
7. Microsoft Foundry

One exception has nothing to do with the model or the platform. It depends on the request itself. When the refused request has Resumable Messages turned on, do not run it through the simple loop over models. Refusals and fallback with Resumable Messages has its own procedure, and such requests follow that one. So before you wire a service into our retry helper, tell me three things: the model ID it calls, the platform it runs on, and whether any of its requests enable Resumable Messages.